Mixing federation rules with agents and environments in one Terraform configuration is possible once the workspace exists. The two kinds need different Claude API credentials, so the beta `anthropics/anthropic` provider is declared a second time with `organization_id`, a `profile` that names the organization-level profile (`admin` after an `ant auth login --profile admin --scope org:admin` sign-in) and `alias = "admin"`. Each organization resource and data source selects that block:

```hcl
resource "anthropic_federation_rule" "example" {
  provider = anthropic.admin
  # remaining arguments: see this resource's Terraform Registry page
}
```